After downloading a workbook that Claude built to audit his company's interview criteria, Abdullahi Brown kept flipping between the spreadsheet and a chat window, copying cells across to ask questions and pasting formulas back. He wants to find criteria that measure the same thing so he can drop them.

Claude in Excel removes the copying. It runs in a sidebar inside Excel, where it can read his data, change formulas and extend the workbook while he stays in the spreadsheet. That makes it a good place to carry on analysis in a workbook Claude created earlier. Abdullahi opens the file in Excel and asks in the sidebar: "Add a tab that checks whether any of our interview signals are redundant, measuring the same thing as another signal we already screen for."